Lena splits her week between a Go service and a Rust command-line tool. In both she wants the language's standard layout applied whenever Claude Code edits a file, without running the formatter by hand.

The claude-automation-recommender skill, part of the claude-code-setup plugin, covers each language with a single detection file. When a project has `go.mod`, the skill recommends a PostToolUse hook that runs gofmt, which gives standard Go formatting. When a project has `Cargo.toml`, it recommends a PostToolUse hook that runs rustfmt, which gives standard Rust formatting. A hook is a command that runs automatically in response to a Claude Code event, and the skill's quick reference lists these two as "gofmt on Edit" and "rustfmt on Edit."

Lena can ask "what hooks should I use?" in each repository. The skill is read-only, and hook configurations go in `.claude/settings.json`.